Anyone may take part in the technical work of the Model Context Protocol project, provided that they comply with the project's charter and other governance documents. No further condition limits technical participation. A developer or company wondering where this open-to-all principle is set down will find it in the MCP Antitrust Policy.